A developer at a document-translation service generates IAM policies with a script that looks up each API route and scopes the matching action to a workspace ARN. The script produces nothing that lets the operations lead ask for more throughput from the web console.

On Claude Platform on AWS, the two actions involved are `ListAccountRateLimitIncreaseRequests` and `CreateAccountRateLimitIncreaseRequest`, which govern the **Request higher limits** button on the Claude Console **Rate limits** page. Neither has a public API route, so a lookup by route never finds them.

The script's scoping would also fail. Both actions are account-scoped, and a statement whose `Resource` is a workspace ARN does not grant them. The developer should add them by hand, with the `aws-external-anthropic` prefix and `Resource: "*"`. The lead also needs the Admin role in the Claude Console.